Automatic test case generation was added to Anthropic's Developer Console on July 9, 2024. With it, a developer who had a prompt and needed cases to test it against could have Claude generate those test cases automatically. The release of that day also introduced an output comparison mode in the Developer Console for looking at outputs from different prompts side by side.